**Q: Got `schema_enforcement_failed`, but there's a tool call and some JSON in the body. Can I salvage it?**

No, discard the whole response. Claude Opus 5.6 and Claude Sonnet 5.6 return `stop_reason: "schema_enforcement_failed"` from the Claude API when structured output, meaning output held to a JSON schema, never matched that schema. What arrives with it is unreliable in three ways. The `content` can be empty, the JSON can be cut short, and any tool calls in the response must not be run.

An agent loop should therefore test for this stop reason before it parses text or executes a `tool_use` block. Even a tool call that looks usable, such as a `send_email` call with a recipient filled in, stays unexecuted when the response ends this way.